**Server-sent events (SSE) and late failures in the Claude API**

Server-sent events (SSE) carry a streaming response from the Claude API. The 200 status on such a response does not certify the whole request, because an error can still arrive afterward, in the middle of the stream. The standard handling built on HTTP error codes doesn't apply to that error. The Claude SDK doesn't retry an error in a stream either, so the application has to catch it while it reads the stream.